Someone extending the streaming helper of the Anthropic Ruby SDK ends a pattern match with a final branch that raises on any event it doesn't recognize, reasoning that loud failures are safer. A reviewer asks her to change it and cites CLAUDE.md in `anthropics/anthropic-sdk-ruby`. The SDK's converters never raise on data that the current version doesn't model, and hand-written code is expected to degrade the same way: handle what it recognizes and pass the rest through. Fallback arms, the catch-all branches of a match, stay no-ops unless the stream is genuinely malformed.

CLAUDE.md singles out three places where this matters especially: `MessageStream`, the tool runner and middleware. An exception in any of them tears down the caller's response. She turns the final branch into a no-op and keeps the raise only for a genuinely malformed stream.